**What goes inside the braces?**

Priya is adding support for long-running, pollable tool calls to her company's Model Context Protocol (MCP) gateway. She drafted a capabilities entry stuffed with options such as a preferred poll rate, and a reviewer asked where those options came from.

SEP-2663 (created 2026-04-27) defines the MCP Tasks extension, which lets a server answer with a handle that the client polls. Its identifier is `io.modelcontextprotocol/tasks`. The proposal defines no extension-specific settings, so an empty object under that key is what signals support:

```jsonc
"extensions": {
  "io.modelcontextprotocol/tasks": {}
}
```

Priya can delete her invented options and keep the bare `{}`. Both clients and servers use this same key in their capabilities. Since SEP-2663 is a Final, historical record, the current MCP specification is the authority if anything has changed since.